After a self-authored skill has been uploaded to a workspace for Claude Managed Agents (beta), four management operations are available for such custom skills: listing them, retrieving one, deleting one, and versioning one. A developer who needs every field of the original upload request, or the full shape of what comes back from it, finds those schemas in the Create Skill API reference.